A graduate student building a question-answering tool for her lab's database has decided to show Claude some sample questions with their SQL. All three of her drafts are simple filters, and she wonders what a more varied set looks like.

The few-shot prompt (a prompt containing example input-output pairs) in the Claude Cookbook guide "Text to SQL with Claude" (September 23, 2024) uses three examples, each with a different SQL pattern:

```sql
-- List all employees in the HR department.
SELECT e.name FROM employees e JOIN departments d ON e.department_id = d.id WHERE d.name = 'HR';
-- What is the average salary of employees in the Engineering department?
SELECT AVG(e.salary) FROM employees e JOIN departments d ON e.department_id = d.id WHERE d.name = 'Engineering';
-- Who is the oldest employee?
SELECT name, age FROM employees ORDER BY age DESC LIMIT 1;
```

The first is a join with a filter, the second an aggregate over a join, and the third a sort with a limit. She can rewrite each one for her own tables.